Helen inherited her aunt's condo along with a tenant, and she has never been a landlord. She wants to read how other owners handled their first months, but she doesn't know the jargon well enough to guess the right keywords, and she has only a regular BiggerPockets membership.

With the BiggerPockets plugin for Claude, she can search BiggerPockets' library of forum discussions and blog articles in natural language. That means she can phrase her question as an ordinary sentence, for example asking what new landlords do after inheriting an occupied property.

Her membership level is no obstacle: content search is available to all BiggerPockets members. Only the plugin's deal calculators require BiggerPockets Pro or an active free Pro trial. Helen adds the plugin to Claude and connects by signing in with her BiggerPockets account.